After prototyping a podcast chapter generator directly on the Claude API, a small media team learns that production will run on Microsoft Foundry and that a sister brand uses Google Cloud. The prototype depends on Claude returning chapter titles and timestamps in a fixed JSON shape, and the team fears having to fall back on prompt wording and cleanup scripts.

That fixed shape comes from structured outputs, which hold Claude's JSON to a JSON Schema, and the feature is stable on each of these platforms:

- Claude API
- Amazon Bedrock, including bedrock-runtime
- Claude Platform on AWS
- Claude Models on Google Cloud, both Anthropic managed and Google managed
- Microsoft Foundry

Both destinations are on the list, so the schema-based approach can stay. The team should still confirm that its chosen model is supported, since some rules and limits differ on Claude 5.5 and earlier models.